**Code Review for Claude Code: what it does**

Code Review for Claude Code analyzes GitHub pull requests (PRs) and posts its findings as inline comments on the lines of code where it found issues. The analysis comes from a fleet of specialized agents that examine the code changes in the context of the full codebase. They look for logic errors, security vulnerabilities, broken edge cases, and regressions. The feature is available on Team and Enterprise plans, except for organizations with zero data retention enabled.